**Q: After upgrading Claude Code, the hash for a plugin we sync from claude.ai changed in our telemetry. Same plugin. Why?**

A version change in how the hash is built can explain it. `plugin_id_hash`, on Claude Code's `claude_code.plugin_loaded` OpenTelemetry event, is a deterministic hash of a plugin's name and marketplace. For plugins synced from claude.ai, Claude Code combines the plugin name with the marketplace name that claude.ai reports for that plugin, and uses `synced` otherwise. Before v2.1.246, the marketplace name reported by claude.ai wasn't part of the hash. If your upgrade crossed v2.1.246, the input can differ and so can the hash. Allow for that when counting distinct plugins across mixed versions.